# Stored but unseen: how hidden comments affect saving

A comment can exist without being readable. On the Security posture page in claude.ai, members record attestations, which are values saved on controls, and an attestation can carry a comment. Certain data-handling settings stop an organization from saving such comments. When those settings begin to apply, an older comment is not erased. It remains stored with its attestation while the page conceals it, and no one in the organization can read it on the page, in the report downloaded from the page, or through the Compliance API.

This gap between what is stored and what is visible explains the refusal. Saving the attestation might delete text that the member has had no chance to read, so the page intentionally blocks the save and shows a message about the comment. Refusals with unrelated causes also exist, and they use different messages.

The protection has two limits. First, it is not applied every time. In some cases a repeated save goes through, and the comment can be deleted without being shown beforehand. For that reason neither the member who was refused nor a colleague should try the save again.

Second, clearing bypasses it. A cleared attestation no longer triggers this refusal, but the hidden comment is deleted for good, and an attestation that was still in effect ends. The confirmation for such a clear normally omits the comment altogether, so a member who relies on the dialog for a warning receives none.

The step that risks nothing stored is to contact the Anthropic account team before retrying or clearing.